**NotebookEdit in Claude Code**

NotebookEdit is the built-in Claude Code tool for modifying Jupyter notebooks. It works on one cell at a time and identifies the cell to act on by its `cell_id`. The tool also has an encoding limit: it refuses to change some files that are not UTF-8. A notebook saved in the Windows-1252 encoding is one example of a file that NotebookEdit declines to modify.